**Can I build `after_id` from the last object's ID?**

I already store the ID of each item I pull from the Claude Compliance API. It seems simpler to feed the last one into `after_id` than to track another field.

**Answer:** Don't construct cursors from object IDs. A cursor is the marker that tells the API where the next page starts, and you should treat `after_id` and `before_id` values as opaque strings that you copy without parsing or assembling. Take the `first_id` or `last_id` value that the previous page returned and send it as your cursor. Keep going until a response has `has_more` set to `false`, then stop. A cursor that the Compliance API can't decode produces a 400 `invalid_request_error`.